# How an asset-comps analysis is written and cited

Anthropic's GitHub repository anthropics/life-sciences contains the file `asset-comps/references/04-writing-style.md`, which sets the writing style and citation standards for asset-comps analyses. It asks Claude to write "in the style of an industry-trained analyst presenting the facts clearly and completely." Four habits make up that style: each section leads with its finding, exact figures come with their comparator and population, unknowns are stated plainly, and comparisons go in tables.

Factual claims are cited with inline markdown links, in which the words of the claim are themselves the clickable text:

```markdown
[descriptive claim text](source_url)
```

A drug's responder rate versus placebo, for instance, links to its PubMed record:

```markdown
[Drug] achieved [X% responder rate vs Y% on placebo](https://pubmed.ncbi.nlm.nih.gov/<PMID>/)
```

These links follow a rule called "one claim per link." Every number, date or status carries the link of whichever document states it, and the linked words may say no more than that document does. A sentence that draws on several sources links each fact separately.

The writer's own thinking is handled differently. An inference or calculation is marked as the writer's own, with wording such as "this implies…" or "by our arithmetic…", and it sits outside the link and not straight after it. Three kinds of content get no citation at all: general medical knowledge (for example, "Phase 3 trials are larger than Phase 2"), the writer's analytical interpretations, and mathematical calculations performed from cited data. For a calculation, the guide says to cite the inputs rather than the calculation.